`diligence-issue-extraction`, a skill in Anthropic's claude-for-legal corporate-legal plugin, closes its output with a next-steps decision tree, and the lawyer picks the branch. The five default branches are draft the X, escalate, get more facts, watch and wait, and something else; they are a starting point to customize, not a lock-in. When more than about 10 issues surfaced, or whenever the user asks, the skill also offers a dashboard with counts by severity, counts by house category, and a sortable grid of issues showing materiality, category and virtual data room (VDR) source.